Hana teaches an evening programming course and wants to show her students the smallest sensible way to configure a Claude Code plugin. A sample with many options would bury the idea, so she is looking for something that fits on one slide.

The basic configuration template suits her lesson. It appears among the examples of the plugin-settings skill in the plugin-dev toolkit, and it is saved as `.claude/my-plugin.local.md`. Its frontmatter, the YAML block between the `---` lines, contains only two keys: `enabled: true` and `mode: standard`. A short markdown description follows.

```markdown
---
enabled: true
mode: standard
---

# My Plugin Configuration

Plugin is active in standard mode.
```

On the slide, Hana marks the two keys as the settings and the text below them as the plain description of what those settings mean.